**What a compaction block replaces**

A summary is text, and that shapes what survives on-demand compaction in the Claude Messages API (beta, header `compact-2026-09-04`). After the application requests a summary, the signed `compaction` block goes first in `messages` and the summarized messages are removed. Three kinds of material lose their effect at that point.

The first is instructions. A `role: "system"` message sent mid-conversation is summarized along with its neighbors when it falls inside the summarized range, and its text instructions stop applying.

The second is effort. Such a message can also set a per-message effort level, which is not carried over. Until some later message sets a level, turns use the request's top-level `output_config.effort`, or the model's default when that field is absent.

Both are repaired the same way. State the instruction or level again in a new `role: "system"` message, place it right after the next new `user` turn, and keep it in the history from then on. Anthropic gives separate placement guidance for applications that keep turns after the block.

The third is attached content. Images, documents, `container_upload` blocks and fetched URLs within the summarized messages are gone once the block stands in for them. Anything a later turn depends on has to be restated or uploaded again.

The block itself can serve as an anchor for prompt caching. Adding `cache_control` to it sets a breakpoint directly after the summary.